**Q: We attach two memory stores to one Claude Managed Agents deployment, one for style rules and one for project notes. How do I tell the agent which is for what?**

Use the optional `instructions` field on each `memory_store` entry in the `resources` array of the beta `POST /v1/deployments` request. It holds guidance for that particular attachment on how the agent should use the store. The text is rendered into the memory section of the system prompt, and the limit is 4096 characters.

```json
"resources": [
  {
    "type": "memory_store",
    "memory_store_id": "memstore_style",
    "access": "read_only",
    "instructions": "Style rules. Check these before writing."
  },
  {
    "type": "memory_store",
    "memory_store_id": "memstore_notes",
    "instructions": "Project notes. Record decisions here."
  }
]
```

The second store omits `access`, so it gets the `read_write` default.